The exception for models that don't accept system messages is the single carve-out from a preserved thinking rule. That rule says to keep the system prompt, tools and earlier messages identical across a Claude model switch, because thinking blocks (earlier reasoning sent back to the Claude API) are tied to that content. A target model that doesn't accept system messages is the exception. Any switch can land on one, including a switch your code didn't make.